In a hiking-trail recommendation app, the developer wants some control over how much Claude spends on each answer. So far the only attempt has been a line in the prompt that reads "don't overthink this."

The Claude API has a setting for this purpose, called effort. It determines how many tokens Claude spends on a response. With the Anthropic Python SDK, it goes in the `effort` key inside `output_config` on a `client.messages.create` call:

```python
client = anthropic.Anthropic()

response = client.messages.create(
    model="claude-opus-5-6",
    max_tokens=16000,
    output_config={"effort": "medium"},
    messages=[{"role": "user", "content": "Suggest a half-day hike with a waterfall."}],
)
```

The level names are `low`, `medium`, `high`, `xhigh` and `max`, though not every Claude model offers all five. Calibration also differs between models, so the developer should compare levels on the model in use before settling on `medium`.